Halfway through configuring a third-party spreadsheet add-on, Ifeanyi is asked to paste a key before it will send his auction-lot descriptions to Claude. He normally signs in from a terminal and has never made one. He also needs access for two workspaces, one for antiques and one for vehicles.

A tool that asks for a key gets a Developer API key, a secret that works with the APIs that call Claude, such as Messages, Files, and Managed Agents. The Claude Console labels it simply "API key" and lists these keys on its **API keys** page.

Reach matters here too. A Developer API key can reach one workspace or several, while CLI sign-in, Workload Identity Federation, and App Attest each give a token for one workspace. Ifeanyi should avoid pasting in an Admin API key, since that kind can't call Claude.